Marta builds a support tool on the Claude Agent SDK for TypeScript and wants conversation transcripts kept in her company's Postgres database. She searches npm for an official storage package and finds nothing to install.

What she needs is a `SessionStore`, the object through which the SDK saves and loads session transcripts. The `anthropics/claude-agent-sdk-typescript` repository has reference `SessionStore` adapters for S3, Redis and Postgres under `examples/session-stores/`. Her npm search failed because these adapters are not published to npm and are not part of the `@anthropic-ai/claude-agent-sdk` package. They are meant to be copied into a project.

Marta should treat the Postgres adapter as a starting point that her team will own. It is a reference implementation: the repository's CI neither builds nor tests it, and it is not maintained as production code.